To call organization webhooks endpoints from a terminal, an admin of a Claude Console organization can obtain a token that belongs to no workspace. The usual admin sign-in with the `ant` CLI changes in two ways: the profile gets a different name than `admin`, for example `webhooks`, in both commands, and the `--admin` flag gives way to `--scope "org:admin"`. Clear `ANTHROPIC_API_KEY` beforehand, since the SDK and CLI prefer that key over the token while it is set.

```bash
unset ANTHROPIC_API_KEY
ant auth login --profile webhooks --scope "org:admin"
export ANTHROPIC_AUTH_TOKEN=$(ant auth print-credentials --profile webhooks --access-token)
```